Naomi writes software for a university library. Her assistant has the catalog open in one tab and a journal site in another, and a long run of upcoming actions all concerns the journal. Naming the tab on every single action seems tedious.

The `switch_tab` action of the browser toolset in the Claude platform's beta Messages API handles this. It takes a required `tab_id` string, the tab to switch to, and makes that tab the active tab. The active tab is the one that actions without a `tab_id` apply to, so after the switch the later actions can leave the field out and still reach the journal.

A call, with example identifiers, looks like this:

```json
{
  "type": "tool_use",
  "id": "call_14",
  "name": "switch_tab",
  "toolset_name": "browser",
  "input": {"tab_id": "journal-tab"}
}
```

Unlike the `tab_id` on `scroll` or `get_page_text`, this one is not optional.